**Q: What does the market-researcher agent in Anthropic's financial-services repo actually do?**

It turns a sector or theme into a research note. The `market-researcher` managed-agent template lives in the GitHub repository anthropics/financial-services, in the directory `managed-agent-cookbooks/market-researcher`. Starting from the sector or theme you give it, the agent works through five stages in order:

1. Industry overview
2. Competitive landscape
3. Peer comps (comparisons across peer companies)
4. Ideas shortlist
5. Research note

The template belongs to the repository's equity-research vertical. It is a Claude Managed Agent template, meant for a platform team to deploy behind its own workflow engine, and it splits the work among three leaf workers: `sector-reader`, `comps-spreader` and `note-writer`.